A science journalist writing about space medicine has collected a mixed bag of reference codes: an astronomy database entry, a preprint number, a book number, two biomedical article IDs and a link to a WHO document. She wonders whether one tool can turn all of them into proper titles and publication details.

Scholar Sidekick, an MCP plugin in the Claude marketplace, resolves eight types of scholarly identifier into structured bibliographic metadata:

- DOI
- PMID
- PMCID
- ISBN
- arXiv
- ISSN
- NASA ADS bibcodes
- WHO IRIS URLs

Every item in her collection falls under one of these types. The tool for the job is `resolveIdentifier`, which accepts a single identifier or a batch separated by commas or newlines. The astronomy entry goes in as a NASA ADS bibcode, and the WHO link goes in as a WHO IRIS URL.